`strict`, `defer_loading`, `allowed_callers` and `eager_input_streaming` are optional tool properties that the wait tool doesn't accept. Setting any of them on the `wait_20261101` entry, which Claude uses to wait for slow results under async tools on the Claude Messages API, returns a 400 error. The same goes for every other optional tool property except `cache_control`. The wait tool's own `max_wait_seconds` is also allowed. Async tools are supported on Claude Opus 4.8 and newer models.

```json
{ "type": "wait_20261101", "name": "wait", "max_wait_seconds": 900 }
```